The supported model list for Claude Managed Agents (beta) has twenty entries, grouped here by family.

- Fable: `claude-fable-5-2`, `claude-fable-5-1`, `claude-fable-5`
- Mythos: `claude-mythos-5-2`, `claude-mythos-5-1`, `claude-mythos-5`, `claude-mythos-preview`
- Opus: `claude-opus-5-6`, `claude-opus-5-5`, `claude-opus-5`, `claude-opus-4-8`, `claude-opus-4-7`, `claude-opus-4-6`, `claude-opus-4-5-20251101`
- Sonnet: `claude-sonnet-5-6`, `claude-sonnet-5-5`, `claude-sonnet-5`, `claude-sonnet-4-6`
- Haiku: `claude-haiku-5-5`, `claude-haiku-4-5-20251001`

Only two of these IDs, one Opus and one Haiku, carry a date suffix.